# Briefing: What a write-spec PRD Contains and Where Its Material Comes From

**Subject.** The write-spec skill in the product-management plugin of Anthropic's anthropics/knowledge-work-plugins repository instructs Claude to produce a product requirements document (PRD).

**Layout.** The PRD opens with a Problem Statement, then moves through Goals, Non-Goals, User Stories, Requirements and Success Metrics, and closes with Open Questions and Timeline Considerations, for eight sections in all.

**The opening.** The Problem Statement is kept to 2-3 sentences describing the user problem. It identifies the people affected and how often they meet the problem, and it states the cost of doing nothing, which may be user pain, business impact or competitive risk. The skill asks that it be grounded in evidence, naming user research, support data, metrics and customer feedback.

**Supporting material.** Three tool categories, written as placeholders, can contribute if they are connected:

- **~~knowledge base**: research documents, prior specs, design docs, user research findings, meeting notes and decision records.
- **~~project tracker**: related tickets, epics or features, any existing requirements or acceptance criteria, and dependencies on other work items.
- **~~design**: mockups, wireframes, design explorations and relevant design system components.

None of them is required. Without them, Claude is told to work wholly from the user's own information and to proceed without asking for tools to be connected.

**The close.** Whatever remains unresolved is listed under Open Questions, where each item is tagged with who needs to answer it: engineering, design, legal or data. Timeline Considerations then records hard deadlines, dependencies and phasing.